**System messages inside the summarized range**

`role: "system"` messages placed mid-conversation get no special protection from on-demand compaction (Claude API beta, header `compact-2026-09-04`). Those inside the summarized range are summarized with everything else, and their text instructions stop applying when the `compaction` block replaces them. To keep one active, repeat it in a new `role: "system"` message right after your next new `user` turn, then leave it in the history. Placement when turns are kept after the block is covered under "Change the system prompt or tools."